**Lecture Notes: Why a Preview Accumulator for Claude Managed Agents Can Be Short**

In Claude Managed Agents (beta), assistant text normally arrives as a buffered `agent.message`, sent once the model request has finished. A stream connection that opts in to live previews also gets an `event_start` announcing the message's `id`, followed by `event_delta` events with pieces of text. This Python function handles parsed JSON events from one connection previewing `agent.message`:

```python
def apply(previews, event):
    if event["type"] == "event_start":
        previews[event["event"]["id"]] = {}
    elif event["type"] == "event_delta":
        parts = previews[event["event_id"]]
        i = event["delta"]["index"]
        parts[i] = parts.get(i, "") + event["delta"]["content"]["text"]
    elif event["type"] == "agent.message":
        previews.pop(event["id"], None)
    elif event["type"] == "span.model_request_end":
        previews.clear()
```

*Why is there no sorting?* Appending deltas as they arrive, keyed by `(event_id, index)`, produces a prefix of `content[index].text` in the buffered event. Arrival order is sufficient.

*Why is resetting on `event_start` safe?* A connection announces each `event_id` no more than once, so the reset cannot wipe text already collected.

*Why is `pop` safe?* The buffered event is the final item that the connection delivers for its `id`.

*Why discard the preview?* A prefix may be shorter than the message. A loaded server can shed deltas, after which that event gets no more of them. The buffered `agent.message` still comes whole, so the client renders its content and never promotes accumulated text to final.

*Why is there no branch for tools?* Previews carry only assistant text from the thread being read. Tool use, tool results, MCP results and other threads' activity are never previewed there.

*Why is there no retry?* Deltas go solely to the connection that asked for them, while it is open, whether it is a session-level or a thread stream. A missed delta cannot be requested again.

The last branch closes previews whose buffered event never came because the turn errored or was interrupted.